The Batch API, a prompt audit and a request for shorter answers all cut Claude costs with no quality cost, but they affect latency differently. The Batch API saves 50% and returns results within 24 hours. A prompt audit against the current model saved 14% on both model upgrades Anthropic tested, improved quality on one, and ran faster because of fewer tool rounds. Asking for shorter answers produced 39% fewer output tokens, about 13% lower cost and faster responses.